While writing tests for a dashboard that shows where each agent's credential came from, Amara finds nine possible values in her editor's autocomplete. She has tried for an hour to trigger `org` and `oauth` without success.

Those values never arrive. In the TypeScript Claude Agent SDK, `ApiKeySource` is the type of `apiKeySource` on the `SDKSystemMessage` init message:

```typescript
type ApiKeySource =
 | "ANTHROPIC_API_KEY"
 | "apiKeyHelper"
 | "/login managed key"
 | "none"
 | "user"
 | "project"
 | "org"
 | "temporary"
 | "oauth";
```

Claude Code reports only the first four, and Agent SDK v0.3.234 and later list those four in the type. The remaining five, `user`, `project`, `org`, `temporary` and `oauth`, stay in the type so that older code still compiles, but Claude Code doesn't report them. Amara can test the four reported values and send the other five to a default branch.